**Q: Where does customer data go when Caylent Accelerate runs? Any record of what the AI did?**

It stays in the customer's AWS account. Caylent runs Accelerate, its Claude-based agentic delivery system, inside customers' own AWS environments through Amazon Bedrock. Anthropic's case study on Caylent names three properties of this setup.

First, no data transits to external systems. Second, no customer data is used for model training. Third, there is a record of the AI's work: an AWS CloudTrail audit log captures every AI-assisted action.